An airline caterer keeps a configuration file that maps each supplier portal to the identifier of the login Claude uses from Slack. The team is deciding whether supplier keys get refreshed by a scheduled job or by an administrator in the browser, and wants the file to stay correct either way.

Each login is a credential in a Claude Tag Bundle, and its ID looks like `apc_01SvpyRQK3nN6eH9uhRA7n1q`. What happens to that ID depends on how the secret changes. An update through the Claude Tag API, which is in beta and open to Claude Enterprise organizations only, keeps the ID. When a person replaces the secret in claude.ai, the credential gets a new ID, and the old one returns `404`.

The scheduled job therefore leaves the file valid. If administrators also replace secrets by hand, list the Bundle's credentials afterward and record the new IDs.